**How to set up a marketing intake channel with Claude Tag**

An intake channel is the Slack channel where other teams post requests for marketing: whether the company can sponsor an event, who approves a use of the logo, who owns customer stories. Claude Tag can reply to each one in its own thread when the answers are written in the team's connected docs.

1. **Have a knowledge and docs connection in the channel.** Google Drive, Notion and Confluence are examples. This connection is how Claude reaches the docs where policies are written.

2. **Try one question and ask for the doc behind the answer.**

   ```text
   @Claude a vendor asked us to sponsor their conference. What's our sponsorship policy, and which doc says so?
   ```

   With the doc named, you can open what Claude read and check the answer against it.

3. **Give the channel a standing role**, so that requests get answered as they arrive and nobody has to write the prompt each time:

   ```text
   @Claude remember for this channel: when someone tags you on a request, answer it from the brand guidelines and the marketing process docs, name the doc you used, and route anything the docs don't cover to the right owner with a one-line summary.
   ```

   The phrase "remember for this channel" stores the role in channel memory. From then on it applies to every person's threads in the channel, not only to yours.

4. **Cover the untagged posts.** The role above is written for requests where someone tags Claude. The Triage requests recipe adds a weekly rollup that also sweeps posts that never tagged Claude.